**One Postgres row per transcript entry**

Each transcript entry gets its own row, with the content in `entry JSONB NOT NULL` and a timestamp in `created_at TIMESTAMPTZ NOT NULL DEFAULT NOW()`. Rows are grouped by `project_key TEXT NOT NULL`, `session_id TEXT NOT NULL` and `subpath TEXT`, where NULL in `subpath` means the main transcript. Inside such a group, `id BIGSERIAL PRIMARY KEY` gives the order. An index on `(project_key, session_id, subpath, id)` is named `claude_session_entries_key_idx`. The table is `claude_session_entries`, used by the reference `PostgresSessionStore` of the Claude Agent SDK for TypeScript. It grows unbounded, so production use needs a retention job.